**What's the Python call to connect a Claude Tag Bundle to one Slack channel? This Bundle holds credentials we're careful with, if that matters.**

It matters. Members of a channel can use its Bundles (named sets of access) through Claude, so a sensitive Bundle belongs only on private channels. Then create a Bundle target, meaning an attachment, of type `slack_channel`:

```python
client = anthropic.Anthropic()

target = client.beta.organization.claude_tag.bundles.targets.create(
    "capp_011CZkZjLP1cWxj5EtMmdgbq",
    target={
        "type": "slack_channel",
        "slack_channel_id": "slch_011CZkZmRt4vNq8sHbYw2KdX",
    },
)
```

The first argument is the Bundle's `capp_` ID. `slack_channel_id` takes the channel's `slch_` ID from the Claude Tag API, not the ID that Slack assigns, and only channels that are set up have one. Your Enterprise Admin API key needs `write:claude_tag`. The API is in beta for Claude Enterprise organizations only.